**Q: Roughly ten seconds into my session the log showed `level=WARN msg="stream disconnected; reconnecting"`. I'm guessing that's normal and nothing was lost?**

That guess is correct. In the OpenShell demo in anthropics/claude-quickstarts, one such warning is expected about ten seconds after a sandbox starts. NVIDIA OpenShell reloads its settings once at that point and closes the sandbox's open connections. The worker, `ant beta:worker run`, reconnects without losing a tool call.

The end of a session has an expected message too. About a minute after the agent finishes, the worker prints `session idle after end_turn; stopping` and exits, and the log then shows `[on-work] ... worker exited rc=0, stopping shs-...`.